**A teammate says we have to move every attachment to the Files API, or our customer-managed key won't apply to it. True?**

No, that migration isn't needed for key coverage. With customer-managed encryption keys (CMEK) on Claude Platform, files and attachments are encrypted with your key on both paths: sent inline with a request, or uploaded with the Files API. Pick whichever suits your code.

The same key also encrypts message content, plus the data that the Batch API and the Skills API store at rest. The boundary to watch is timing rather than upload route. Anything written before your key took effect remains encrypted with Anthropic's key, so a file uploaded earlier isn't under yours.